**One batch entry, two build steps (Claude API, Rust)**

An entry in a Message Batch has an inner part, what Claude is asked, and an outer part, the label attached to it. The Anthropic Rust SDK builds them separately. Asking `claude-opus-5-6` to summarize Macbeth with a 16000-token limit starts with the inner part, made by `BatchCreateRequestParams::builder()`. The outer part comes from `BatchCreateRequest::builder()`, which receives the `custom_id` and the finished params.

```rust
let params = BatchCreateRequestParams::builder()
    .model("claude-opus-5-6")
    .messages([MessageParam::user("Summarize Macbeth")])
    .max_tokens(16000)
    .build();
let entry = BatchCreateRequest::builder().custom_id("request-2").params(params).build();
```